**`402` and `403` refusals: no charge, and no gain from resending**

A `402` or `403` refusal in Claude Platform OAuth linked billing (beta) persists for as long as its cause does, so sending the identical request again won't help. The exception is the first seconds of a new connection, the record that ties a customer's Claude organization to one of your user profiles. As for cost, any request that the Claude API refuses before Claude starts a reply is billed to no one, neither your organization nor the customer's.